**TypeScript MCP tutorial client dies on startup. I've seen `spawn uv ENOENT`, `Connection closed` and `Error: Cannot find module` on different tries. Meaning?**

Each message from the TypeScript client in the Model Context Protocol (MCP) "Build an MCP client" tutorial points to a different check.

- `Error: Cannot find module`: look at your build folder and make sure TypeScript compilation (`npm run build`) succeeded.
- `spawn uv ENOENT` or `spawn node ENOENT`: ensure that the command named in the message, `uv` or `node`, is available.
- `Connection closed`: check the server path, then run the server command directly to see whether it starts.

For example, if `node build/index.js node ./weather/build/index.js` reports `Connection closed`, try `node ./weather/build/index.js` by itself.